Requests to memory store endpoints in the Claude Managed Agents beta do not use the header that most of the feature relies on. Agents and sessions are enabled by `managed-agents-2026-04-01`, but Memory Stores have a header of their own that is swapped in for it on those endpoints. A developer who works with Memory Stores needs the value `agent-memory-2026-07-22`.